A team convention that Claude overlooked, such as how the team checks its work, can be corrected in a way that lasts beyond the current thread. Saving the correction to memory puts it in the channel's notes, which helps all members of the channel on later tasks. In Claude Tag, a user does this after reviewing a result by giving the correction with this phrase:

```
remember for this channel
```